**`Anthropic.ModelListParams` and `Anthropic.ModelRetrieveParams` (Claude TypeScript SDK)**

`Anthropic.ModelListParams` and `Anthropic.ModelRetrieveParams` are the parameter types of the non-beta Models methods in `@anthropic-ai/sdk`. From the SDK release that targets Claude API version `2026-10-21`, neither type includes a `betas` property. A call that has to send beta headers moves from `client.models` to `client.beta.models`, as shown here.

```typescript
// Before
const page = await client.models.list({ betas: [beta] });

// After
const page = await client.beta.models.list({ betas: [beta] });
```